An event planning app asks `claude-opus-5-6` about the weather for an outdoor wedding. The developer set Claude up to find functions on demand and sees that it located `get_weather`, yet the response contains no forecast and ends with `stop_reason: "tool_use"`. It looks as if the request stopped halfway.

This is the expected flow for the tool search tool on the Claude API. The search runs server-side and loads tools that were marked `defer_loading: true`, but running a discovered tool remains the application's job. After Claude searches the catalog, discovers `get_weather` and calls it, the response ends with `stop_reason: "tool_use"`.

The app then executes `get_weather` with the input that Claude supplied and returns the output in a `tool_result`, as with normal tool calls. The same applies to both search variants, `tool_search_tool_regex_20251119` and `tool_search_tool_bm25_20251119`, on Claude 4.5 and later models.